**Onboarding conversation: what a Claude Platform OAuth back end puts in the request body**

*A new engineer reviews a Claude Platform OAuth (beta) billing integration with the service's maintainer.*

**New engineer:** Our helper adds the same three fields to several calls. Why?

**Maintainer:** Those identify our app. Every `POST` to the token, revocation and pushed authorization request (PAR) endpoints carries them in the body:

```json
{
  "client_id": "<our client ID>",
  "client_assertion_type": "urn:ietf:params:oauth:client-assertion-type:jwt-bearer",
  "client_assertion": "<JWT from our identity provider>"
}
```

**New engineer:** The JWT seems to make `client_id` redundant.

**Maintainer:** It stays required. If we were a confidential client using a secret, `client_secret` would replace the two assertion fields, again in the body.

**New engineer:** Does the JWT have to be minted specifically for this call?

**Maintainer:** `auth.claude.com` accepts any JWT from our provider that fits the app's subject pattern and claim conditions. If the pattern also matched another team's workload, that workload's token would pass. We tighten both in the app's client authentication settings.

**New engineer:** What does the PAR call add?

**Maintainer:** The authorization request itself. Four parameters have fixed values, and the rest come from our app, the customer or the attempt:

| Fixed | Supplied by us |
| --- | --- |
| `response_type=code` | `client_id`, `redirect_uri` |
| `code_challenge_method=S256` | `code_challenge`, `state` |
| `connection_type=organization_shared` | `scope` |
| `connection_auth_target=platform` | `user_profile_id` |

**New engineer:** So these go to the approval page in the browser?

**Maintainer:** No, they go to `https://auth.claude.com/v1/oauth/par`, alongside the client authentication fields.